One host application might let a person pick context from a list or tree view. Another might provide a way to search through and filter what servers offer, and a third might add context on its own, guided by heuristics or by what the AI model selects. All of these are valid under the Model Context Protocol (MCP), version 2026-07-28, since implementations may expose resources (server data shared as model context) through any interface pattern that suits them. This design, which leaves the choice with the host, is why MCP resources are called application-driven.